A contractor setting up spending automation for a manufacturing client finds that every call fails with a 400, whether it reads caps, sets them or lists employees' requests for more. The message says "overage billing is not enabled for this organization".

The problem lies in the account setup. The Claude Enterprise Admin API is in public beta and available to organizations on Enterprise plans with usage credits enabled, and its spend limit and increase request endpoints, under `/v1/organizations/spend_limits` and `/v1/organizations/spend_limit_increase_requests`, check both conditions.

The message the contractor sees means that usage credit billing isn't enabled. The client's Primary Owner can turn on usage credits under Billing settings in Claude. A different 400, "this endpoint is not supported for this organization type", would mean that the organization isn't on an Enterprise plan, which these endpoints require.